**Four mistaken assumptions about thinking blocks and context editing**

Thinking block clearing (`clear_thinking_20251015`) belongs to context editing, a Claude API beta enabled with `context-management-2025-06-27`. Its `keep` option controls how many recent assistant turns retain their thinking blocks.

**"A value of 1 saves the previous answer's thinking."** Not when the request closes with a user message that opens a new turn. The turn in progress is counted, so `{"type": "thinking_turns", "value": 1}` then strips thinking from all earlier assistant turns.

**"Each user-role message starts a turn, and only turns with thinking count."** Both halves are wrong. A user message holding nothing but `tool_result` blocks extends the current turn, and every other kind begins a new one. Turns with no thinking blocks still count toward N.

**"Editing history in my own code is equivalent to letting the API do it."** The two differ on models with preserved thinking. There, server-side context management never invalidates thinking blocks, while changes that a client makes to earlier turns can invalidate the thinking in every assistant turn that follows.

**"The strategy is only for removing thinking."** It can also retain everything, which is the configuration that maximizes prompt cache hits. In the Python SDK:

```python
response = client.beta.messages.create(
    model="claude-opus-5-6",
    max_tokens=16000,
    messages=[{"role": "user", "content": "Hello"}],
    betas=["context-management-2025-06-27"],
    context_management={
        "edits": [
            {
                "type": "clear_thinking_20251015",
                "keep": "all",
            }
        ]
    },
)
```

Note that `"all"` is a plain string here, in place of the `thinking_turns` object.